Abency lets users analyze two advertising platforms from Claude: Google Ads and Meta Ads. The plugin, which connects Claude to a marketing agency, lists seven tools with the `ads_` prefix in the Claude marketplace. They are `ads_ad_groups`, `ads_ads`, `ads_campaigns`, `ads_compare`, `ads_overview`, `ads_search_terms` and `ads_timeseries`. Its listing says the analysis happens in natural language, without opening any dashboard.